**Could someone show a full Python example of a Claude Managed Agent with locked-down web access, US-local search results and a cap on fetched page size?**

This agent on `claude-opus-5-6` covers all three, using Claude Managed Agents (beta header `managed-agents-2026-04-01`):

```python
client = Anthropic()

agent = client.beta.agents.create(
    name="Research Agent",
    model="claude-opus-5-6",
    tools=[
        {
            "type": "agent_toolset_20260401",
            "configs": [
                {
                    "name": "web_search",
                    "allowed_domains": ["docs.example.com", "arxiv.org"],
                    "user_location": {
                        "type": "approximate",
                        "country": "US",
                        "timezone": "America/Los_Angeles",
                    },
                },
                {
                    "name": "web_fetch",
                    "blocked_domains": ["ads.example.com"],
                    "max_content_tokens": 50_000,
                },
            ],
        }
    ],
)
```

Search is limited to the two hosts in `allowed_domains`, and fetch can never reach `ads.example.com`. `user_location` belongs on `web_search` and localizes its results. `max_content_tokens` belongs on `web_fetch` and caps how much fetched page content enters the context, here 50,000 tokens.